**Choosing where the self-hosted Agent Proxy finds a secret**

A secret for the self-hosted Agent Proxy (Claude Code) can live in a file, an environment variable, AWS Secrets Manager, or Google Cloud Secret Manager. The matching values are `file:<path>`, `env:<NAME>`, `aws-secretsmanager:<arn-or-name>` (on AWS), and `gcp-secretmanager:projects/<project>/secrets/<secret>/versions/<version>` (on Google Cloud). Storing the value directly in the proxy's YAML secrets file is what `inline:` does, so avoid it. Whichever location you pick, you declare it in the `material` field of the secret's entry in that file.